Sofia's museum-guide app calls the Claude API through a small Python helper that hands back only the reply's text. After she added a tool for opening hours, her code had no way to see that Claude was asking for it; the helper had thrown that part away.

For tool use, a chat helper should return the full message object, not just text. A message can hold several content blocks, including a tool use block that requests a tool, and returning the whole object preserves all of them. The end of her helper should look like this:

```python
message = client.messages.create(**params)
return message
```

Here `params` is the dictionary of request settings. With the complete message in hand, her loop can check for a tool request, append the response to the history, and pull out text separately when it needs to show something.